**Exact matching in Messages API prompt caching**

Prompt caching on the Messages API depends on an exact match: the API reads from the cache only when the earlier messages in a request are identical to the ones it cached. Since every request in a conversation carries the full history, the app should resend those earlier messages exactly as it first sent them. A changed earlier message is one of the usual reasons why `cache_read_input_tokens`, the count of tokens read from the cache, falls below the previous turn's value.